Mei maintains an older Model Context Protocol (MCP) server for a library catalogue, and she is writing a validator for the log entries it sends to clients. She has been guessing which properties may be left out.

MCP defines them in `LoggingMessageNotificationParams`, the params of the `notifications/message` notification. Two fields are required: `level`, of type `LoggingLevel`, states the severity, and `data` holds what is being logged. Two are optional: `logger`, a string naming the logger that issued the message, and `_meta`.

```typescript
interface LoggingMessageNotificationParams {
  _meta?: NotificationMetaObject;
  level: LoggingLevel;
  logger?: string;
  data: unknown;
}
```

Her validator should therefore reject an entry missing `level` or `data` and accept one without `logger`. This type is deprecated as of MCP protocol version 2026-07-28 and remains in the specification for at least twelve months.